An essay, a short story or any other run of paragraphs needs no manual splitting before Claude can cite it through the Claude API. Automatic sentence chunking handles the division, and each citation in the response marks its passage with character positions whose count begins at zero. An application can use those positions to find the passage in the original string. This pairing of sentence chunks and 0-indexed character indices is what the plain text document type provides, and simple prose is the material it is best for.